**Q: A coworker has a "Learn my writing style" button in Claude for Outlook and I don't. What am I missing?**

One cause is a missing per-user identity. Chat history in Claude for M365 can fall back to a per-installation identifier, but the Outlook writing style guide has no such fallback. If you have neither a Claude account sign-in nor a Microsoft Entra ID identity that Office can read, the add-in has no per-user key to mark a style guide with.

In that state it doesn't learn a style from your sent mail, doesn't offer the "Learn my writing style" button, and doesn't send a style guide that an earlier version built. You can still type guidance into the Writing style field, and that text works.